**Worked example: a book club schedule published with Build Once AI Pages**

This example follows one page through its life using Build Once AI Pages, a Claude marketplace plugin that publishes and hosts web pages from an AI. Each stage reflects what the plugin's listing says it can do.

*Making the page.* An organizer asks Claude to write an HTML page listing a book club's upcoming meetings. The listing covers two kinds of output, an HTML page or a small static site, so a single schedule page fits.

*Publishing it.* The organizer then asks for the page to be published. A request to publish is the case that the plugin's publish-and-host skill names in its description. According to that description, the skill takes a web page made in the conversation and puts it online at its own Build Once address in one step.

*Sharing it.* Once the page is live, the organizer has a link to send to the other members.

*Changing it.* A meeting moves to a different evening. The listing states that a published page can be updated at the same address, so the revised schedule appears where the first version did, and the link that members already hold still points to it.

*Removing it.* When the season ends, the organizer no longer needs the page. The listing says that a page can also be taken down later.